An operations manager lets software carry out tasks for customers and needs to know whether each one really finished, and who takes over if it didn't. Rocket Money has a defined process for this in Rowan, its text-message financial assistant. According to Chase Adams, VP of AI Engineering, speaking with Anthropic, the team uses Claude to check agentic actions, the tasks an agent performs for a user. First, Claude classifies whether the agent actually completed the work, such as whether a subscription cancellation succeeded. If it did not, the agent classifies why not. It then hands off to a human in the loop, who decides what happens next. Adams described this as part of how Rocket Money keeps accuracy high in personal finance, a high-trust domain.